**I stepped away from Claude Code for lunch and my usage still went up. How, if I wasn't typing anything?**

Check for background work, which keeps sending requests whether or not you're at the keyboard. Three things in Claude Code do this:

- a `/loop` you have running
- a goal's check, which happens after every turn
- subagents, the helpers Claude delegates work to, which run in the background by default when Claude starts them

Keep an eye on these when you're holding costs down. Running `/usage` in the session is the first step, and on Pro, Max, Ultra, Team, and Enterprise it includes a breakdown by subagent.